Thirty days of data retention is the requirement for one group of Claude models on Microsoft Foundry, with an exception for customers who qualify for zero data retention on them. Anthropic calls these Covered Models. A subscription that has legacy zero data retention (Legacy ZDR) still needs its qualification confirmed by the Anthropic account team. Foundry customers going ahead with 30-day retention take their instructions from the "Data retention practices for Covered Models" support article instead of the Claude Console steps.